# Briefing for a budget owner: what the $0.75 triage session does and does not show

An engineering proposal cites Anthropic's triage-agent test on Claude Sonnet 5, run August 24 and 25, 2026, with the 5-minute prompt cache and an 80,000-token trigger for compaction (summarizing the history once the prompt grows to that size). Some test arms started at low effort, then switched to the default effort and added a tool. Both changes force cached tokens to be written again. Three points matter for the forecast.

**The cheapest arm did not beat the baseline on caching.** Making both changes on the first request after the first compaction cost $0.75 USD per session, and making no changes cost $0.81 USD. Their cache re-write costs differed by under $0.01 USD. The lower total came from the low-effort requests before the change and from two no-change sessions that compacted a second time near the end. The supported claim is that well-timed changes added almost no re-write cost.

**The expensive arm includes one unusually cheap session.** Mid-session changes averaged $0.95 USD over five sessions. One cost $0.82 USD because Claude Sonnet 5 mis-called the search tool after compaction and received empty results. That session is counted, and the arm averages $0.98 USD without it.

**Quality stayed roughly level.** All three August 24 arms averaged 14.2 of 20 labels. The August 25 arm, which made the changes on the request that triggered compaction, averaged 14.7 at $0.92 USD per session. Timing moved cost in this test while accuracy barely changed.